**Request hook**

A request hook is something you write and install on the machine of a Claude Tag self-hosted Agent Proxy to limit what Anthropic receives. The proxy, in public beta, runs in your network and sends Anthropic a check describing a session's HTTP or HTTPS request before forwarding it. The hook comes earlier than that check. It sees each request to a host other than `api.anthropic.com`, and it sees the request's body up to a size limit that you can set.